Selecting Connect on a plugin's Connectors tab and then either signing in or creating an account is how a user gets started with Beckett. Those are the steps given in its Claude marketplace listing, which describes Beckett as holding notes that organize themselves along with reminders, recipes, watchlists, birthdays and habits that Claude can find and update.